# Worked example: one project under two retention periods in Claude Desktop on 3P

An administrator of Claude Desktop on third-party (3P) sets `chatSessionRetentionDays` to 30 and `taskSessionRetentionDays` to 90. These keys delete idle chats and idle tasks. A user on version 20.10192.0 has a project with three chats and two tasks, no scheduled tasks, and no reminders. Day 0 is the last day anyone uses the project.

**After day 30.** The project has been unused for the chat period, so the app deletes all three chats, including one whose last message was months earlier and which the project's activity had kept. The tasks stay, since each period is applied on its own.

**After day 90.** The two tasks go too.

**What remains.** The project is still there with its files, instructions, and memory, and the user's memory is intact. Claude had produced two spreadsheets in one of the tasks. The one saved in the project's folder survives. The other was only an output of the task, so it was deleted with the task.

**Variation: a chat leaves the project.** Suppose the user takes one chat out on day 20. A new 30-day period begins for that chat at that point. Deleting the project would likewise start a new period for each of its chats and tasks.

**Variation: an older app.** On a version before 20.10192.0, project activity protects nothing. The months-old chat would have been deleted once it alone had been idle for 30 days, even though the project was being used.